**Q: When the Zyte Web Data plugin for Claude Code creates a project, do I have to work out which libraries it needs?**

You don't. The plugin's Claude marketplace listing says that the Scrapy projects it creates are scaffolded, meaning set up with their starting structure, with all necessary dependencies. Three of those dependencies are named: scrapy-poet, scrapy-zyte-api and web-poet. The listing introduces them with the word "including", so the three names are not presented as a complete list. One of them shows up directly in the generated code, because the page objects that Zyte Web Data writes to extract data are web-poet page objects.